**Turning on security scanning without opening it to everyone**

Olu administers Claude for a software firm. He wants team leads to be able to start scanning their own repositories, and the central security group to see everything, but he doesn't want every employee doing both.

Claude Security, a beta feature for Claude Enterprise accounts, leaves these decisions to admins. Olu enables it in the admin console at claude.ai/admin-settings/claude-security.

Next he configures capabilities in custom roles. These determine two things:

- which RBAC (role-based access control) roles can create Projects, a Project being the unit of access control and billing that holds the repositories;
- who can view, triage, or manage all Projects.

For his case, Olu lets the team leads' role create Projects and gives the security group's role the capability to view, triage, or manage all of them.